**Q: Which classic OAuth scopes exist for Zoom Docs?**

Ten, according to the classic scopes reference in the Zoom plugin for Claude (`partner-built/zoom-plugin/skills/oauth/references/classic-scopes.md` in the anthropics/knowledge-work-plugins repository). A scope is a named permission tied to a set of Zoom APIs. The Docs category lists:

- `docs:delete`
- `docs:delete:admin`
- `docs:read:admin`
- `docs:write:admin`
- `docs_file_uploads:write`
- `docs_file_uploads:write:admin`
- `docs_import:read`
- `docs_import:read:admin`
- `docs_import:write`
- `docs_import:write:admin`

Four of the permissions come as pairs, a plain form and an `:admin` form: delete, file upload, import status and import creation. The two scopes for basic file information, `docs:read:admin` and `docs:write:admin`, appear in that list only in their `:admin` form.